**The Console links for Claude Managed Agents need a workspace in the URL. What does launch-your-agent put there before it knows mine?**

It uses `default`. The launch-your-agent Claude Code skill tells Claude to fill the `<workspace>` segment of links such as `https://platform.claude.com/workspaces/<workspace>/deployments` with `default` until the workspace is known. That value resolves when the API key lives in the default workspace. Otherwise Claude adds a one-time note telling the founder to switch workspaces with the picker, and pointing out that Settings → API Keys shows which workspace the key belongs to. The placeholder is temporary: once the founder pastes any Console URL, Claude lifts the workspace ID from it and uses that ID in every later link.